**Teleport requirements: clean git state and same account**

Teleport (`claude --teleport`) pulls a Claude Code cloud session into your terminal, and two of its requirements concern your working tree and your login. The git state must be clean: commit your changes first, or stash them when Teleport prompts you. You must also be authenticated to the same claude.ai account that was used in the cloud session.